**Q: Does an MCP extension have to climb through Experimental, Beta and Stable before it can join the core spec? And can anything skip Beta?**

Stable isn't a required stop on the way to core. A Model Context Protocol (MCP) extension starts as Experimental and must then pass through Beta. From Beta there are two routes: the extension becomes Stable, or a Standards Track SEP (an MCP proposal on that track) promotes it directly into the core specification. Taking the Stable route doesn't close the door, since a Stable extension can also be promoted into core later.

Skipping Beta is possible in only one case: the Core Maintainers waive the requirement by a recorded vote. Without that waiver, Beta is mandatory.